Admin consent in Microsoft Entra, when run again for Claude's Microsoft 365 connector, adds back every permission the connector requests. Any permission that was revoked earlier and should stay removed has to be revoked once more afterward. When restricting access for work or school accounts, check the tenant's actual grant too: some Microsoft Graph permissions overlap, and the grant may include permissions beyond those the connector now requests.